**Do newer or experimental MCP features get a shorter deprecation period than long-established ones?**

Not under SEP-2596. The Model Context Protocol's feature lifecycle and deprecation policy, created 2026-04-17, has no maturity tiers: it applies one twelve-month floor between deprecation and removal to every Active feature, however recently it was added. Twelve months is a minimum, and Core Maintainers may leave a feature Deprecated for longer. Shortening the floor for a security risk is a separate case that requires its own SEP. The idea of an Experimental tier, with a shorter window or none at all, was considered an open question and left for a follow-up SEP, so SEP-2596 itself does not define one.